**Q: At what point in the bash tool loop do I scrub tokens and keys from stdout, before or after the API call?**

Before. In the Claude API's bash tool (`bash_20250124`) flow, Claude asks for a command, your application runs it, and the output travels back as the `content` of a `tool_result` block in the next `user` message. Redaction goes between the second and third steps: once the command's output is in hand, remove credentials and any other secrets, then build the `tool_result` from the cleaned text. Output reaches Claude only when your application returns that block, so your code gets to inspect it first. Treat redaction as one control among several, alongside an isolated session, allowlist validation, resource limits and logging.